"desktop_project_move" is a value of the `basis` field, which explains why a role was granted automatically, on the `role_assignment_granted` activity in the Claude Compliance API feed (`GET /v1/compliance/activities`). It marks the owner of a local project that Claude Desktop moved to their Claude account as a private project. Moves recorded before this value existed (November 2026) omit `basis`.

```json
{"type": "role_assignment_granted", "basis": "desktop_project_move"}
```